**`email_verified`: `true` or absent**

`email_verified` is an ID token claim in Sign in with Claude (beta) that is either `true` or not present at all. It matters when the token's `sub` (the per-app user identifier) is new and an existing account has the same email address.

- **`true`:** The app uses that account, and the user doesn't need to log in to it.
- **Absent:** The user logs in to that account once to prove ownership, even when the browser is already logged in to it. A login to a different account must not be linked.